**Thinking type 'between_tools' in the Claude API**

'between_tools' is one of the values of `thinking.type` in the Claude API. With this type, thinking is turned off. Any short progress updates that the model writes between tool calls come back as thinking blocks. Whether a given model accepts the value is reported by the `between_tools` key of the `ThinkingTypes` object in the Claude Models API.